**`required: true` in `executeWithDegradation`**

The `required: true` flag marks an operation that the chain cannot do without, in the `executeWithDegradation` example from the Zoom plugin's authorization-patterns reference. If the access token lacks any of that operation's scopes, the function throws an error and the whole chain fails. The message names the operation and lists the scopes in its `requiredScopes` array.

```javascript
if (!hasPermission) {
  if (op.required) {
    // Required operation - fail the chain
    throw new Error(`Missing required scopes for ${op.name}: ${op.requiredScopes.join(', ')}`);
  }
  // ...
}
```